# From eligibility to first tool call: the order of an MCP tunnel rollout in claude.ai

Bringing a private Model Context Protocol (MCP) server to claude.ai through an MCP tunnel passes through three stages, and each one depends on the stage before it.

The first stage is eligibility. Claude Enterprise is the sole plan that offers MCP tunnels in claude.ai, yet holding the plan is not sufficient. Anthropic enables the feature organization by organization, and tunnels can't be used until that access has been granted. The request goes to the Anthropic account team and includes the organization ID. Compliance settings can also rule tunnels out: under certain configurations, for instance the HIPAA configuration, the feature isn't offered. After access arrives, an Owner, meaning a member with the Owner or Primary Owner role, sees **Tunnels** in **Organization settings** and creates a tunnel and its tokens there.

Deployment comes second. The infrastructure team uses the tokens to run the tunnel stack, a small group of containers inside the organization's network. A team that targets Kubernetes installs it with Helm, while a team with a Linux host installs it with Docker Compose.

Verification is the third stage, and either deployment path includes it as a test of a tool call. Each tunnel has a tunnel domain such as `abc123.tunnel.anthropic.com`, and nothing other than Claude can send requests to it. A browser or a `curl` command therefore has no role in this check. The Owner adds the server as a connector under **Organization settings > Connectors**, and the test is run from Claude.